**Taking a tunnel host out of service while a proxy error is fixed**

Stopping the tunnel client with `docker compose stop tunnel-client` makes a Docker Compose host of a Claude Enterprise MCP tunnel take no requests. That is the first move when the recreated proxy's log lacks the expected line. Fix the error next, then rerun the whole sequence from the deployment directory:

```bash
docker compose stop tunnel-client &&
  docker compose up -d --force-recreate mcp-proxy tunnel-client &&
  sleep 5 && docker compose logs mcp-proxy
```

The line to find in the output is `mcp-proxy listening`.